**What is the J.P. Morgan Asset Management (55ip) connector for Claude, and can anyone use it?**

J.P. Morgan Asset Management (55ip) is a connector listed in the Claude marketplace on claude.com. It lets financial advisors develop and analyze personalized, tax-aware portfolio transition scenarios, meaning plans for moving a client's existing holdings into a new investment strategy with attention to the tax consequences. Access is restricted. The listing states, "This Connector capability is for existing 55ip clients only." An advisor who is not already a 55ip client falls outside the group that the connector serves, even though the listing appears in the marketplace with an "Add to Claude" option.